**Code review: a Python script's client for Claude Platform on AWS**

A developer submits a local script that builds a client for Claude Platform on AWS, the Anthropic-operated service accessed through AWS. The pull request notes that the value in `CLAUDE_CONSOLE_KEY` was created in the standard Claude Console at platform.claude.com.

```python
import os
from anthropic import AnthropicAWS

client = AnthropicAWS(
    api_key=os.environ["CLAUDE_CONSOLE_KEY"],
    aws_region="us-west-2",
)
```

**Comment 1: the key comes from the wrong console.** Keys from the standard Claude Console serve the first-party API, and the Claude Platform on AWS endpoint does not accept them. Keys for this service are managed in the AWS Console. Open **Claude Platform on AWS → API keys**, click **Generate a key**, and copy the value.

**Comment 2: the argument is valid but optional.** Passing `api_key` works in Python. Setting `ANTHROPIC_AWS_API_KEY` in the environment is the alternative. If the script is ported, the option is `apiKey` in TypeScript and PHP, `APIKey` in Go, `.apiKey()` in Java, `AwsClientOptions.ApiKey` in C#, and `Auth::ApiKey` in Rust.

**Comment 3: the region can also move to the environment.** `aws_region` is the Python argument, and `AWS_REGION` is the variable. Every AWS commercial region is supported. The value should be the region of the workspace, whose ID the client picks up from `ANTHROPIC_AWS_WORKSPACE_ID`.

```bash
export ANTHROPIC_AWS_API_KEY='<key from the AWS Console>'
export ANTHROPIC_AWS_WORKSPACE_ID='wrkspc_01AbCdEf23GhIj'
export AWS_REGION='us-west-2'
```

**Comment 4: check IAM before merging.** An IAM principal that authenticates with a key must hold `aws-external-anthropic:CallWithBearerToken`. That action comes on top of the permissions a principal needs for Signature Version 4 (SigV4) signing, which include `sts:GetWebIdentityToken` and `sts:TagGetWebIdentityToken`.